An off-the-shelf OAuth library powers the "link your Claude organization" button in a wholesale bakery ordering assistant. One day it reports an unknown error code for a café that signed up twice.

The code is `user_profile_already_linked`, the only redirect error in Claude Platform OAuth (a Beta Service) that isn't standard OAuth 2.0, so it needs a handler of its own. It's returned in either of two situations:

- The customer's organization is already linked to your app through a different user profile, as with the café's second account.
- The user profile is already linked to your app through a different organization.

Handle it in two places. On the redirect it arrives in the `error` query parameter. The token endpoint returns the same value in its JSON body if the profile or organization was linked another way between the approval and the code exchange.